# Worked example: Claude for Outlook in a GCC High tenant

Priya administers a Microsoft 365 tenant in GCC High. Her organization uses Claude for Outlook through a third-party platform, Amazon Bedrock, and generates its add-in manifests with the setup wizard.

GCC High is outside the global cloud, the only place where Anthropic's multi-tenant application exists, so Priya starts in the Microsoft Entra admin center. She opens App registrations, creates a registration, and picks "Accounts in this organizational directory only". On the Authentication page she adds a Single-page application platform with this redirect URI:

```
brk-multihub://pivot.claude.ai
```

In Advanced settings she switches "Allow public client flows" to Yes. She then adds the required Microsoft Graph delegated permissions, grants admin consent, and copies the client ID.

Because the wizard builds her manifests, she does not add the ID by hand. She supplies it to the wizard as `graph_client_id`.

The remaining choice is `graph_cloud`, the setting that names the tenant's cloud. Priya may leave it out: at sign-in the add-in recognizes GCC High, and likewise 21Vianet, from the authority host that Outlook reports. Stating `us-gov-high` explicitly is recommended when a compliance program wants endpoints fixed in the reviewed manifest, not derived at runtime.

A colleague who runs a DoD tenant asks whether he can omit it too. He cannot. DoD and GCC High use the same authority host, so DoD always requires the value. In his manifest, each URL beginning with `https://pivot.claude.ai/?m=` ends with:

```
&amp;graph_client_id=YOUR_CLIENT_ID&amp;graph_cloud=us-gov-dod
```